**`...OfBetaManagedAgentsAgents` and `...OfBetaManagedAgentsAdvisors` roster constructors**

`BetaManagedAgentsMultiagentRosterEntryParamsOfBetaManagedAgentsAgents` and `BetaManagedAgentsMultiagentRosterEntryParamsOfBetaManagedAgentsAdvisors` build multiagent roster entries for Claude Managed Agents (beta). In Go SDK v2 (API version `2026-10-21`) both lose their `type_` argument. Their spelling depends on the release. Older v2 versions end in `s`, while the latest version uses `BetaManagedAgentsMultiagentRosterEntryParamsOfBetaManagedAgentsAgent` and `BetaManagedAgentsMultiagentRosterEntryParamsOfBetaManagedAgentsAdvisor`, named after the renamed union fields `OfBetaManagedAgentsAgent` and `OfBetaManagedAgentsAdvisor`.